**Am I right that Syracuse's Jeff Rubin is upbeat about AI in education but still thinks it carries risks?**

Yes. Jeff Rubin, Syracuse University's Chief Digital Officer, said that once the university started talking with psychologists, education PhDs and people who have studied cognitive behavior, it saw a real opportunity. He also acknowledged real concerns and said guidelines and guardrails are needed. He framed the choice for an educational institution as either ignoring AI, which he said many institutions are doing, or preparing students to succeed in the new environment and teaching faculty to use it effectively. In his words, AI is going to be a life skill: "Not just a career skill. A life skill."